Whether a stop has a token is expressed through two objects in the Claude API's beta Messages API. A stop with a token is described by `BetaResumptionAvailable`, and a stop without one by `BetaResumptionUnavailable`, whose `type` is `"unavailable"`. Together they form `BetaStopDetailsResumption`. For refusal stops the unavailable object is paired with `BetaResumptionAvailableOnOtherModel` instead, and that union is called `BetaRefusalStopDetailsResumption`.